A cautious developer has copied the crop-and-magnify helpers into her Python project and wants proof that they work before Claude ever calls them. She would also like known numbers to compare against.

The Claude Cookbook zoom-tool notebook, written for the Anthropic Python SDK, runs such a manual test. `prepare_image()` resizes an image to the size Claude will see, and `handle_zoom()` crops a region from the original and magnifies it. The test zoomed into the top 30% of a chart:

```python
view = prepare_image(chart_image)
result = handle_zoom(chart_image, view.size, x1=0, y1=0, x2=view.width, y2=int(view.height * 0.3))
```

The chart measured 1325x777 pixels, and Claude sees it at that original size. The call cropped a 1325x233 px region and returned it magnified to 2576x453 px. The text block in `result` read:

```
Zoomed into (0,0)-(1325,233) of the image you see at 1325x777px: a 1325x233px region of the original, returned magnified to 2576x453px.
```

An image block with the JPEG crop followed it.